`Anthropic::Model::CLAUDE_OPUS_5_6` is a model constant in the Anthropic Ruby SDK, accepted as the `model` argument of a Claude API request. The symbol `:"claude-opus-5-6"` is accepted in the same place. Message roles are similarly flexible: `role` takes either the string `"user"` or the symbol `:user`. The request below pairs the constant with a symbol role.

```ruby
anthropic = Anthropic::Client.new
anthropic.messages.create(
  max_tokens: 1024,
  messages: [{role: :user, content: "Hello, Claude"}],
  model: Anthropic::Model::CLAUDE_OPUS_5_6
)
```